No cleanup job has to be configured by the customer for expired encrypted prompts, responses, and model reasoning, because Anthropic removes each object itself when all of its contents have passed the retention period of up to 28 days. Some objects, along with old versions, stay longer than that. This arrangement applies to Sealed Safety Data on Claude Platform when the customer-owned storage for the beta Enterprise Frontier Safeguards (EFS) is an Amazon S3 bucket.